Claude Code rollouts that spread fastest, Anthropic observed, had a dedicated infrastructure investment before broad access. A small team, sometimes a single person, wired up the tooling so that Claude already fit developer workflows the first time developers used it. At one company a couple of engineers built a suite of plugins and MCPs that were available on day one. At another, an entire team focused on managing AI coding tools had the infrastructure ready before the rollout began. In both, developers' first experience was productive rather than frustrating, and adoption spread from there.